**Adding, listing and deleting the playlists of a Zoom channel**

Working with the playlists of a particular channel in Zoom Video Management calls for different scopes than creating or editing a playlist, which use scopes like `video_mgmt:write:playlist`. Adding playlists to a channel is listed under `video_mgmt:write:channel_playlists`, seeing them under `video_mgmt:read:list_channel_playlists`, and deleting them under `video_mgmt:delete:channel_playlists`, with an `:admin` variant for all three. The matching endpoints are Add, List and Delete channel playlists, documented in the granular OAuth scopes reference of the partner-built Zoom plugin in anthropics/knowledge-work-plugins.